**Pointing a Slack channel at an archived or unknown environment**

An attempt to run a channel's sessions in an archived environment fails with `400`, since only an active environment is accepted. An `env_` ID, or a `ccpool_` ID for a self-hosted runner pool, that the organization doesn't have fails with `404` instead. Restricted pools are subject to their own rules. A channel that stores nothing takes the nearest level's value, or `null` if there is none. The setting involved is `environment_id` in the Claude Tag API, a beta that only Claude Enterprise organizations can use.